**A history sidebar, a reset button and a cloud move**

A real-estate listing writer wants past chats in a sidebar and a "start over" button. The team also plans a move to Microsoft Foundry and hopes that smaller uploads will ease its rate limits.

The smaller uploads come from message threads, a Messages API beta (header `message-threads-2026-08-12`) that keeps a conversation on the server briefly. No API lists, reads or deletes a thread. The sidebar therefore reads from the app's own database, and "start over" sends a fresh `"thread": {"type": "create"}` request.

The move is possible: threads are available on the Claude API, Claude Platform on AWS, Claude Models on Google Cloud (Anthropic managed), and Claude in Microsoft Foundry. Rate limits and pricing are the same with or without a thread. The gain is smaller requests and a lower, steadier time to first token.